**I'm writing cloud permissions for the project that hosts our Agent Proxy and runners. Which compute rights do I strip from the runner role?**

In any cloud project or account hosting Claude Code's self-hosted Agent Proxy (public beta), a runner, or the orchestrator, rule out these rights:

- creating, changing, or deleting VMs
- running commands on VMs
- deploying code
- reading or copying disks, snapshots, or VM images

One exception exists: a runner may delete its own VM. Apply the list beyond the runner role, because it covers every identity that sessions can use, including the proxy's cloud identity and credentials in bundles or the secrets file. These rights are examples of the wider rule that sessions get no route to those machines.